When a long turn in a Claude Desktop SSH remote session is lost before Claude has finished responding, one possible cause is that the host ended the Claude Code engine early. On Linux hosts, a time limit has this effect: the engine stops once it arrives at the limit, and the turn it was working on can be lost with it.